A `StructuredOutput` call is how a Claude Agent SDK agent returns its answer when `outputFormat` (TypeScript) or `output_format` (Python) is set, and each call arrives in the message stream as two blocks. The first is a `tool_use` block named `StructuredOutput`, whose input is the object the agent produced for the JSON Schema. The second is a `tool_result` block reading `Structured output provided successfully`. If the object doesn't match the schema, the `tool_result` carries `is_error: true` instead.